A freelance bookkeeper serving several online shops asks how a month-end report should state which systems it covers. She wants a layout to look at.

Anthropic's Small Business plugin gives one in its month-end-prep skill, for the close packet that gets forwarded to accountants and lenders. The example note has two parts:

```
Reconciled: Xero (ledger: bills, invoices, and bank transactions), Shopify
(settlements), PayPal, Ramp (cards).
Not available: Stripe — auth expired Jul 24. Stripe activity is not included
in this close.
```

The "Reconciled:" line lists the systems used, with a role in parentheses for most of them: Xero as ledger, Shopify for settlements, Ramp for cards. PayPal appears without a label.

The "Not available:" line carries three pieces of information. It names the missing source, gives the reason (expired auth in the example), and states that the source's activity is not included in the close.